**On Claude Platform on AWS I can open the Request higher limits form, but sending it errors. My colleague doesn't even see the button. Same bug?**

Two different missing permissions, most likely. **Request higher limits** passes through the AWS gateway, so the IAM principal used for Claude Console sign-in needs two actions in addition to the Admin role:

- `aws-external-anthropic:ListAccountRateLimitIncreaseRequests` makes the button visible. Lacking it, the **Rate limits** page silently shows **Contact sales**, which fits your colleague's case.
- `aws-external-anthropic:CreateAccountRateLimitIncreaseRequest` lets you submit. Lacking it, the form errors on send, which fits yours.

If both are granted and the symptoms persist, check whether your organization has HIPAA readiness, Zero Data Retention (ZDR), or customer-managed encryption keys (CMEK) enabled. Those organizations can't use the form.